**`status.healthy: true` after a failure**

When `status.healthy` returns to `true` for a customer-owned storage bucket, the bucket has passed Anthropic's latest daily check that reached a result. The field is in the Claude Admin API response to `GET /v1/organizations/external_storage/{external_storage_id}`, which needs the `anthropic-beta: efs-2026-10-01` header. At that point, tell your Anthropic account team that the bucket works again. They can then confirm whether Anthropic needs to recover data from the time it failed.